Kenji has inherited a Zoom bot that a departed colleague built from Zoom's beginner tutorial project. Incoming events are failing a signature check, and he does not know which file to open.

The layout of `chatbot-nodejs-quickstart`, as the Zoom plugin's Team Chat samples reference in Anthropic's `knowledge-work-plugins` repository records it, points him to `utils/validation.js`, which handles webhook signature verification. The project is an Express app started from `server.js`, with EJS templates in `views/`. Webhook events and the OAuth flow live in `routes/`, while helpers live in `utils/`:

```
chatbot-nodejs-quickstart/
├── routes/
│   ├── zoom-webhookHandler.js     # Webhook event handling
│   └── oauth-routes.js             # OAuth flow
├── utils/
│   ├── zoom-api.js                 # API helper functions
│   ├── zoom-chatbot-auth.js        # Token generation
│   └── validation.js               # Webhook signature verification
├── views/                          # EJS templates
├── server.js                       # Express app
└── .env.example                    # Environment variables
```

If the trouble turns out to involve tokens instead, `utils/zoom-chatbot-auth.js` is the file to read next.